`load_test_mode` is an opt-in block in the Claude apps gateway config, added with Claude Code 2.1.283 on September 25, 2026. When it is in use, the gateway builds and signs requests but does not send them upstream, and clients receive a canned reply. Its purpose is to let a gateway deployment be load tested.